**I've set up a few MCP servers before, and I like to see the tool list before I add anything. What exactly does the Intercom one in the Claude marketplace expose?**

The Intercom MCP Server, as listed in the Claude marketplace on claude.com, provides six tools:

```
search
fetch
search_conversations
get_conversation
search_contacts
get_contact
```

Two of the names refer to conversations (search_conversations and get_conversation), two refer to contacts (search_contacts and get_contact), and the remaining two are simply search and fetch. The listing describes the server as giving AI tools access to Intercom customer data, which it spells out as conversations, tickets and user data.